**Q: Does "Hosted on Azure" for a Claude deployment in Microsoft Foundry mean inference runs inside my own Azure tenant? And where is the data stored?**

It does not run in your tenant. A Claude deployment hosted on Azure runs inference in an Anthropic-operated service on Azure infrastructure. Anthropic processes prompts and completions on Azure infrastructure and stores retained content there. Retained content includes content flagged by Anthropic's safety systems for Anthropic to review.

One category is kept elsewhere: operational data that contains no prompts or completions is stored on Anthropic's systems outside Azure. Examples are safety classifier scores, identifiers, and usage and billing data. This applies when Claude Desktop on 3P (third-party) uses a Microsoft Foundry deployment with the Hosted on Azure option.